**Q: Minimum Claude Code version for making mods?**

Use Claude Code v2.1.287 or later. To see which version you have, run this in your shell:

```bash
claude --version
```

The requirement applies to both ways of creating a mod, which is a Claude Code plugin with a JavaScript or TypeScript entry file whose functions run when events happen. You need that version when you ask Claude to write the mod from a description and also when you write the files yourself.